Seeing new objects in a Google Cloud Storage bucket after setup test requests proves less than it might seem. It tells you nothing about whether Transcripts arrive, or whether Safety Cases, which your team reviews, arrive. On Claude Models on Google Cloud (Anthropic managed), the objects that appear from test requests to a workspace with Enterprise Frontier Safeguards (EFS, in beta) are one kind of data: Sealed Safety Data.